Ceilings and expected savings in a Claude API cost review have one job, which is planning. They let a developer rank levers such as caching, batching and input hygiene and choose which ones merit testing. They are not results. A result exists only once a change has been validated on the project's own workload and measured there. An estimate and a measurement should not look the same in a report.